**Q: I'm in-house at one company and want to track employee leaves. I need to set up `matter-workspace` for that, don't I?**

No. In Anthropic's Employment Counsel Plugin (`employment-legal`, in the anthropics/claude-for-legal repository), `/employment-legal:matter-workspace` is for multi-client private practice only. It manages matter workspaces, with the options new, list, switch, close and none.

Leave tracking uses two other skills:

```
/employment-legal:log-leave
/employment-legal:leave-tracker
```

`log-leave` adds a new leave to the leave register, the plugin's record of leaves. `leave-tracker` checks the open leaves for deadline alerts and for decisions that are required.